# A short glossary of Claude cost metrics, each with a measurement

Unless noted, figures come from Anthropic's 478-problem SWE-bench Pro coding subset, whose scores are not comparable to the public leaderboard. Effort is the per-request level (`low`, `medium`, `high`, `xhigh`) that trades cost for intelligence.

**Cost per solved task.** This is spending measured against successes, and a stronger model can raise it. With both models at shipped defaults and priced as a customer is billed, it was 21% higher for Claude Opus 5 than for a single run of Claude Opus 4.8, although Opus 5 solved 12 more points of tasks.

**Work per task.** Output tokens and cache reads indicate how much a model did. Claude Opus 5.5 at `low` used a little over half the output tokens and a little over a third of the cache reads of Claude Sonnet 5.5 at `high`, its default.

**Caching factor.** Token cost with every input token at the input price, output unchanged, is divided by the metered cost, where a task's first request is a cache write. Recorded Claude Opus 5.5 token counts yield 2.4, 3.3, 3.8, and 5.4 from `low` through `xhigh`, the last from one run.

**Cost tail.** These are the most expensive runs. On 10 BrowseComp browsing problems, a Claude Fable 5 orchestrator delegating to one Claude Sonnet 5 worker cost $12 USD at the 90th percentile and $42 at worst. Claude Fable 5 alone cost $33 and $84. The averages were $6.45 and $11.99 per run. Both configurations had already solved those 10 problems when they were selected, the delegated runs are the selection runs themselves, and the delegated figures have a measurement band of about 20%.